Tagged IDs are the prefixed identifiers that Workload Identity Federation on Claude Platform uses for three kinds of object: `fdrl_...` for a federation rule, `svac_...` for a service account and `wrkspc_...` for a workspace. The organization is identified differently, by a UUID. That UUID appears on the Organization page in the Claude Console and goes in the `organization_id` field of the token exchange request or in the `ANTHROPIC_ORGANIZATION_ID` variable that the Anthropic SDK reads.

```bash
export ANTHROPIC_FEDERATION_RULE_ID="fdrl_..."
export ANTHROPIC_SERVICE_ACCOUNT_ID="svac_..."
export ANTHROPIC_WORKSPACE_ID="wrkspc_..."
export ANTHROPIC_ORGANIZATION_ID="<organization UUID>"
```